# Worked example: a noisy test run in Claude Code

A developer on Claude Code 2.1.267 asks Claude to run a large test suite and explain the failures. Four behaviors from September 2026 releases shape the session.

**The output is long.** Claude receives command output inline up to a limit, and beyond it the output is saved to a file. The developer wants Claude to see more of the log directly, so they raise `bashOutputMaxChars`. For a run started as a background task, the matching setting is `taskOutputMaxChars`. Both arrived in 2.1.261 (September 4, 2026) and go up to 128K characters.

**A runaway test prints without end.** Saving to disk has its own bound. Version 2.1.265 (September 8, 2026) capped tool results saved to disk at 1 GB, and the preview in the conversation says when the saved file was truncated. Seeing that notice, the developer knows the file is incomplete.

**The API goes quiet.** One request gets no response headers. Under the 2.1.261 handling, the retry waits as long as `API_TIMEOUT_MS` allows, 10 minutes by default. Before that release it waited another 3 minutes. The on-screen messages name what to change.

**The summary has to reach the clipboard.** The session runs commands in the sandbox, and `pbcopy` fails there. Claude Code 2.1.267 (September 9, 2026) improved its sandbox guidance so that Claude suggests `/copy` when clipboard commands like this one fail inside the sandbox, and the developer uses that command.